A ski-resort booking site has moved its snow-report agent to a new sandbox setup, yet one forgotten scheduled job keeps launching runs on the old one. The developer wants those launches blocked while the old settings stay readable. A second setup, created by a typo, should simply go away.

Claude Managed Agents (beta) calls these setups environments and offers two ways to retire one. In the Python SDK:

```python
# Old setup: read-only, no new sessions
client.beta.environments.archive(environment.id)

# Mistaken setup: remove it
client.beta.environments.delete(environment.id)
```

Each call takes the ID of the environment being retired. Archiving suits the old snow-report setup, because the environment becomes read-only and no new session (an agent run) can start on it. Deleting suits the typo. Doing neither leaves an environment in place, since environments persist until they are archived or deleted.